`tool_addition` and `tool_removal` blocks let a Claude API conversation change its tool set without editing `tools`, so the cached prefix survives. They belong to a family of append-only forms that cover most edits to `system` or `tools`. A `role: "system"` message placed inside `messages` replaces an edit to `system`, and a turn-scoped reminder using `clear_at` carries text that should not persist. Availability of each form varies by model and should be checked first.